**Decision Guide: Getting Work Out of the Descript Plugin for Claude**

After an edit made through the Descript plugin for Claude, the next step depends on what you need to do with the result. The plugin's marketplace listing describes these routes.

**You want others to watch the video.** Ask for a shareable video link.

**You need the subtitles as a separate file.** Export them in SRT, a subtitle file format. The plugin can add captions to any video and translate subtitles into more than 60 languages, so translation and export can go in one request. The listing's sample prompt is "Add Spanish subtitles and export the SRT file."

**You plan to continue in another editing program.** Send an editable timeline to Premiere Pro, DaVinci Resolve, or Final Cut Pro.

**You would like to make the last changes yourself in Descript.** Open the project. Every edit is made by Underlord, Descript's AI editor, in a Descript project that you can open and finish by hand.

Among the tools that the plugin lists, three carry publishing or export in their names:

```
publish_project
export_transcript
export_timeline
```

The plugin's editing and import tools, for the earlier stages of a job, are `prompt_project_agent`, `transcribe_audio_video`, `create_social_clips`, `import_media`, `import_drive_media`, and `import-claude-motion-from-url`.